When a Claude Enterprise member's request to increase their spend limit is approved automatically, their per-user limit receives an automatic raise. No other kind of limit can get one. The raise is temporary: some time after its `expires_at` datetime, Anthropic reverts the limit. In the Anthropic Terraform provider, this raise shows up in the read-only `auto_raise` attribute of `anthropic_beta_spend_limit`, which holds `null` for a limit without a raise.